**Mirroring session transcripts to external storage**

Keeping a copy of agent session transcripts in outside storage became possible in release 0.2.113 of the Claude Agent SDK for TypeScript, as an alpha feature. Sessions that already existed could be migrated with `importSessionToStore()`, and developers writing their own store had `InMemorySessionStore` as a reference implementation, along with the `SessionKey`, `SessionStoreEntry` and `SessionStore` types. The mirroring itself is set up through the `sessionStore` option, which `query()` and the session helpers accept.